Shippo is multi-carrier shipping software. According to its listing in the Claude marketplace, it lets e-commerce businesses, marketplaces, and platforms connect to shipping carriers around the world from one API. The carriers it names are USPS, UPS, FedEx, and DHL, along with 40+ more. Shippo also has a connector for Claude, which brings this multi-carrier shipping to Claude and works against the user's Shippo account.